To test a wedding seating planner offline, a developer wants to write a fake streamed reply and needs to know which kinds of event it should contain.

A Claude Messages API stream has six event types, and the TypeScript SDK exposes each one as `event.type`:

| Event | Role |
| --- | --- |
| `message_start` | Message metadata, once at the beginning |
| `content_block_start` | A text or `tool_use` block begins |
| `content_block_delta` | An incremental update for each token or chunk |
| `content_block_stop` | A block finishes |
| `message_delta` | Message-level updates, with `stop_reason` and usage |
| `message_stop` | Message complete, once at the end |

A content block is one piece of the reply, such as a passage of text or a tool call. A short text reply goes through the six types in the order shown, so the fixture can follow the table from top to bottom.